# Two starting points, one target: comparing Claude Haiku 5.5 migrations

Team A runs a desktop automation agent on Claude Haiku 4.5. Team B maintains an older coding assistant on Claude Haiku 3. Both call the Messages API and both want Claude Haiku 5.5. How much they change depends on where they begin, because the migration checklist has one group for every starting model and a second group for Claude Haiku 3.5 or earlier.

**Work both teams share.** Each one removes `temperature`, `top_p` and `top_k` from its requests. Each one also finds requests that finish `messages` with an assistant turn for the model to continue, a technique called prefill, and rewrites them to finish with a user turn. These are two of several items in the shared group.

**Team A's tool change.** Its agent uses computer use through `computer_20250124`, which gives way to the `computer_toolset_20260801` toolset. If the team ran on Amazon Bedrock, `computer_20251124` would also work. Team A stops after the shared group.

**Team B's additional work.** Starting from Claude Haiku 3 adds these items:

| Area | Change for Claude Haiku 5.5 |
| --- | --- |
| Code execution tool | `code_execution_20250522` to `code_execution_20250825` or later |
| Text editor tool | Move to `text_editor_20250728` |
| Stop reasons | Handle `refusal` and `model_context_window_exceeded` |
| Tool call strings | Allow trailing newlines in exact matches |
| Prompts | Review them |

A team on Claude Haiku 3.5 would follow Team B's list, not Team A's.